**Choosing where a recurring Claude Code job should live**

Priya leads a team that builds logistics software. Each Monday she opens a terminal and asks Claude Code to audit the project's dependencies, and some weeks she forgets. She wants the job to happen without her.

Claude Code has four ways to run work automatically on a recurring basis, whether that is a weekly dependency audit, a morning review of open PRs, or an overnight check for CI failures. What decides between them is where the task should run:

- Cloud scheduled tasks run in the cloud, Anthropic-managed by default.
- Desktop scheduled tasks run on her machine through the desktop app.
- GitHub Actions runs the work in her CI pipeline.
- `/loop` runs in the current CLI session.

Her first step is to settle which of those places suits the audit, and then set up the matching option.